**We rolled out Claude Tag in Slack a while ago. In what situations is it worth pulling settings through the API for an audit?**

Three situations call for an audit with the Claude Tag API (beta, Claude Enterprise only):

1. Claude behaves in a way you can't explain in one channel. Settings can come from the channel, its workspace, or the organization-wide Slack defaults in claude.ai, and the API names the origin of each value.
2. You need to locate where access to a sensitive system is attached. The API shows the channels and workspaces where a Bundle, a named set of access like connectors and repositories, is attached.
3. You have to report how Claude is configured in every channel, which means listing workspaces, channels and Bundles.